# Code review: spinner tips in a Claude Code project file

The pull request adds custom tips, shown in the spinner while Claude works, to `.claude/settings.json`:

```json
{
  "spinnerTipsOverride": {
    "tips": [
      "Run the linter before committing",
      { "id": "db migrations", "text": "Read the migration guide", "priority": 20 },
      { "id": "lint", "cooldownSessions": 3 }
    ]
  }
}
```

**Comment 1: wrong file for objects.** The key is allowed here, but on v2.1.247 or later, project and local settings contribute plain string tips only. Tip objects, `tipsFile`, `label`, and `excludeDefault` are honored from user settings, the `--settings` flag, and managed settings. The first three of those also require v2.1.247. Move the objects or convert them to strings.

**Comment 2: invalid fields.** An `id` allows up to 64 letters, digits, `.`, `_`, or `-`, so `db migrations` has an illegal space. `priority` runs from `-10` to `10` (default `0`), and it only orders tips that have gone unshown equally long, higher first. The `lint` entry lacks the required `text`, a single line of up to 500 characters from which Claude Code strips ANSI escapes and control characters and collapses whitespace. Its `cooldownSessions` of `3` is within `0` to `1000`. Keep ids unique, since the first duplicate wins.

**Comment 3: quiet failure.** An invalid entry is dropped with a debug warning while the settings file stays accepted, so these mistakes are easy to miss. The ceiling is 200 tips across `tips` and `tipsFile`.

**Comment 4: ordering.** The plain string gets default cooldown and priority with a position-based id, so reordering resets its show history. An explicit `id`, in a file that honors objects, preserves history and cooldown across edits.